**Q: What does the merchant Agent SDK runtime in commerce-agents do differently if I point it at an earlier model?**

For what its README calls "earlier models," `merchant_agent_sdk` moves grounding into the host. `run_turn` performs the reads that the grounding rules call for and appends their results to the message. When a change request ends with nothing staged, it sends the staging reminder as a second pass. Turn closing is handled by a hook: on an earlier model, a post-tool-batch hook ends the turn on its chips. The README adds that on an older CLI the model writes a closing line instead. These are listed among the differences from the Messages API runtime.